A firewall and a TLS-intercepting forward proxy are the two things to examine when a Claude Enterprise MCP tunnel client fails its network checks. The firewall is the suspect when DNS or TCP fails, so hold its rules against the stack's outbound connections. It is also the suspect for a TLS failure with no interception in place. Where a forward proxy does intercept TLS, the remedy is the one for `certificate signed by unknown authority`. All three results come from running the tunnel client's `doctor` command.